**Q: I've told Claude who reads the message and how long it should be. How do I handle the things I don't want it to mention?**

Those belong in the constraints part of your prompt, which tells Claude what the reply must stick to or leave out. Constraints sit alongside context (purpose, destination, reader) and output format (how the reply looks). Consider a dental booking app on Claude Platform that texts appointment reminders. A colleague writing that reminder would ask, "Should it name the treatment? Should it give advice?" Your answers are the constraints. In that case the treatment name can show on a locked phone where others see it, and advice about the visit should come from the dentist. Phrase each constraint as an instruction, with its reason when Claude couldn't guess the purpose.